The Summary sheet is the first of three sheets in the workbook produced by cash-flow-snapshot, a skill in Anthropic's small-business plugin. It holds the 30/60/90-day forecast table with confidence bands. Beneath each window's row, inline sub-rows list the individual transactions behind the figure, with inflows in green and outflows in red. The stated purpose is to make the estimates auditable without leaving the Summary sheet.